The decision is made: a father buying his daughter a graduation gift has settled on the MacBook Pro. His usual routine would be to open one store after another and jot each price on an envelope.

Claude in Chrome, the browser extension available to all paid plan subscribers, can do that round of checking for him. Once a product has been picked, Claude can check multiple retailers to find the lowest current price. This works as a follow-up to a product comparison, in the same conversation.

He types: "I think I want the MacBook Pro. Can you check a few sites and find where it's cheapest right now?" Because the search involves visiting retailer sites, Claude may ask for permission before opening new ones, depending on the permission mode he uses.